After an update, the vault tool that Lucía's key-fetching script calls began printing a welcome banner. The script still exits cleanly and the key is visible when she runs it, but Claude Code now fails with `Your apiKeyHelper script is failing`.

The `apiKeyHelper` setting names a command whose output Claude Code uses as the API key, so extra text breaks it. When the command prints something besides the key, such as a login banner or a log line, the terminal panel shows `returned output that cannot be used as an API key`. The panel says what's wrong without repeating the output. Lucía needs to change the script so stdout carries only the key.

Older versions behaved differently. Before v2.1.227, Claude Code sent whatever the command printed, after trimming surrounding whitespace.